**Q: I'm an accountant. When the old QuickBooks connector for Claude is retired, I just switch to the "Intuit QuickBooks" one like everyone else, right?**

Not quite. The retirement notice for "[Retiring] Intuit QuickBooks" names two different replacements depending on who you are. The general instruction for continuing to use QuickBooks in Claude is to connect "Intuit QuickBooks". Accountants get a separate line telling them to connect "Intuit Accountant Suite [Beta]", so that is the one the listing directs you to. Note the "[Beta]" label in its name. The old connector leaves the Claude directory on Dec 22, 2026, and stops working in January 2027.